Before promising a client anything, Halima wants proof that her PHP hosting setup can reach Claude. She is after the shortest script that sends one greeting and shows what comes back.

The Anthropic SDK for PHP does this in a few lines. On PHP 8.1.0 or later, she installs it with `composer require "anthropic-ai/sdk:^1.25.0"`, adds a PSR-18 HTTP client if she has none (`composer require guzzlehttp/guzzle`), sets the `ANTHROPIC_API_KEY` environment variable, and writes:

```php
<?php

use Anthropic\Client;
use Anthropic\Messages\Model;

$client = new Client(
  apiKey: getenv('ANTHROPIC_API_KEY') ?: 'my-anthropic-api-key'
);

$message = $client->messages->create(
  maxTokens: 1024,
  messages: [['role' => 'user', 'content' => 'Hello, Claude']],
  model: Model::CLAUDE_OPUS_5_6,
);

var_dump($message->content);
```

The program builds a client with her API key, sends a single user message to the model named by `Model::CLAUDE_OPUS_5_6` with `maxTokens` at 1024, and dumps the reply's `content`.